**Letting code execution call my own inventory tool**

*I have a custom tool defined in Go for the Claude API. I'd like it to be callable from code execution. What is that called, and what do I change?*

That is programmatic tool calling, and the Anthropic Go SDK needs two edits in `Tools`. Add the code execution tool as `OfCodeExecutionTool20260120`, and give your custom tool an `AllowedCallers` list containing the string `"code_execution_20260120"`. No beta namespace or header is involved.

```go
Tools: []anthropic.ToolUnionParam{
    {OfCodeExecutionTool20260120: &anthropic.CodeExecutionTool20260120Param{}},
    {OfTool: &anthropic.ToolParam{
        Name:           "check_stock",
        Description:    anthropic.String("Check stock for a SKU. Returns it as JSON."),
        InputSchema:    anthropic.ToolInputSchemaParam{Properties: map[string]any{"sku": map[string]any{"type": "string"}}, Required: []string{"sku"}},
        AllowedCallers: []string{"code_execution_20260120"},
    }},
},
```

A pending call comes back as a `ToolUseBlock`. Your next request must pass the container id, or the API rejects it, and its user message must hold only `tool_result` blocks.